# Troubleshooting: Claude Desktop devices are on the wrong release channel

The managed-configuration key `releaseChannel` (Claude Desktop 3.1623.0 and later) selects `stable` or `staggered`. When devices update at an unexpected pace, check these causes.

**Symptom: devices run a week or two behind, although stable was intended.**

Inspect the exact spelling of the value. It must be lowercase. Claude Desktop cannot read `Stable` with a capital letter, and it treats any unreadable value as `staggered`. That channel updates less often, usually on Thursdays, and is typically 7 to 14 days behind `stable`, which matches the symptom. Until the value is corrected, these devices receive features and fixes late, including security fixes. Write `stable`, or remove the key, since an unset key means `stable` and the device then takes each release as it rolls out.

**Symptom: `staggered` is set, but some devices do not follow it.**

Look at how the app was installed and how the user signs in:

- On Linux, the key does nothing.
- On a Microsoft Store install, the key does nothing.
- A user signed in to Claude.ai stays on `stable` unless the organization manages Claude Desktop from the Admin Console.

**Symptom: a value from a user or a server seems to be ignored.**

Check what the MDM (device management) profile contains. If it holds only app-behavior keys, Claude Desktop disregards user or server values that could undo `releaseChannel`. Put any such value you rely on into the MDM profile itself. The same rule protects `relaunchEnforcementHours` and `configRecheckIntervalMinutes`, the two keys that time configuration changes.